The output template of the outreach-composer skill, in Anthropic's Small Business plugin, opens with a heading and two labeled lines:

```
## Outreach — <who it's for>

Voice: <one line on what was matched, or that a profile was just built>
Hook:  <the specific thing this is grounded in, and its source>
```

The heading names the audience. The "Voice:" line reports which voice was matched, or that a profile was just built. The "Hook:" line gives the specific thing the outreach rests on and where it came from.